**How do I attach a CA certificate to a tunnel through the Claude API?**

Send a request to the Create Tunnel Certificate endpoint, `POST /v1/tunnels/{tunnel_id}/certificates`. It registers a public CA (certificate authority) certificate on the tunnel whose ID you put in the path. The endpoint is part of the Tunnels API, which is in research preview. Two things follow from that status: every request needs the `anthropic-beta: mcp-tunnels-2026-06-22` header, and the API may change without a deprecation period. The certificate goes in the JSON body as `ca_certificate_pem`, and a successful call returns a `BetaTunnelCertificate` object that describes the registered certificate.